Several engineers in a Model Context Protocol (MCP) Interest Group have a rough idea for a new capability. Their drafts are scattered across personal repositories, and nobody is ready to commit to a formal proposal.

Experimental extensions are MCP's incubation pathway for this phase. They let Working Groups and Interest Groups prototype ideas and collaborate on extension concepts before or alongside a SEP, the proposal that is filed in the main MCP repository.

The draft has two possible homes. It can go under `specification/experimental/` in an existing `ext-` repository, where an Extension Maintainer adds it. Or any Maintainer can create a separate repository with the `experimental-ext-` prefix, as in `experimental-ext-interceptors`. Everything inside an `experimental-ext-` repository is Experimental, which means it may change at any time without notice, or disappear.